**Which event names should I listen for to keep my user table in sync with Managed Agents vaults?**

Claude Managed Agents (beta) offers webhooks for lifecycle changes to vaults (per-user credential collections) and to the credentials inside them. Five to know:

- `vault.archived`: a vault was archived.
- `vault.deleted`: a vault was deleted.
- `vault_credential.archived`: a credential was archived, directly or through vault archival.
- `vault_credential.deleted`: a credential was deleted, directly or through vault deletion.
- `vault_credential.refresh_failed`: an `mcp_oauth` credential could not be refreshed, due to an invalid refresh token or an irrecoverable OAuth server error.

Subscribing to these tells you when a credential is archived, deleted, or fails to refresh. These five are not the complete set of webhooks that the platform provides.